Before each demo of a Ruby karaoke-playlist suggester, a developer who signs in with `ant auth login` wants a quick step that freshens the stored access token without displaying it on the shared screen. The step is needed because the Anthropic Ruby SDK doesn't renew that token.

```bash
ant auth print-credentials --access-token > /dev/null
```

Three details matter. First, renewal is conditional: the command renews and saves the token if it has expired or expires within 2 minutes, so a token with more time left can still expire later in the demo. Second, the `> /dev/null` redirect keeps the token out of the terminal and logs. Third, the command may warn that it couldn't renew the token, and the fix then is to sign in again with `ant auth login`. A running app picks up the new token on its next request.